**Setting up Claude Code in a new repository**

Begin by checking whether the repository contains an `AGENTS.md`. If it does not, have Claude Code produce a starter `CLAUDE.md` with `/init`, then improve that file through `/memory`. Servers that the project depends on are configured with `/mcp`. Any subagents you want for delegated side tasks come from asking Claude to create them. Finally, define your approval rules by running `/permissions`.